**How do I confirm that Inference hooks are really blocking the files my rules deny?**

Test file checks (beta, Claude Enterprise) with a real upload. Once you're enforcing, wait about a minute for the change to spread. Then open a chat on claude.ai and upload one file that your rules deny. Avoid plain text and code files, since those might get no file check. You should see the file refused and find the deny in your AI security server's records.

If the file is accepted, review these:

- **Recent errors**
- your rules
- **Enforce verdicts**
- **Mode**
- **Requests inspected (%)**
- **Who is inspected**